**I heard Claude for Excel can't follow references from one tab to another. Still true?**

Not according to Alice Fong of Anthropic's corporate finance and strategy team. In May 2026 she reported that Claude for Excel had once been unable to follow references across tabs, but had improved to the point of tracing a balance sheet that won't balance through multiple tabs to find the root cause. She also uses it as a first step with unfamiliar work: when she opens a financial model she hasn't seen before, she asks Claude to summarize the key drivers and flag structural issues before she invests time in it.